`.webSearch`, `.webFetch` and `.codeExecution` are the three entries that the `serverTools:` array of `ClaudeLanguageModel` can hold in Claude for Foundation Models (Swift, beta, OS 27 betas). They execute on Anthropic's infrastructure within a single round trip, leaving the framework nothing to call on the device. Both web tools take an optional `maxUses` and an optional `domains` filter, written `.allowing([...])` or `.blocking([...])`.

```swift
let model = ClaudeLanguageModel(
  name: .sonnet5,
  auth: auth,
  serverTools: [
    .webSearch(maxUses: 5),
    .codeExecution,
  ]
)
```